**How Claude Tag remembers something for an entire workspace**

A naming rule that the whole organization follows is useful wherever Claude Tag is working, not just in the channel where it was mentioned. Claude can keep such knowledge in a form available to all channels, private channels among them. Only public channels feed this shared store. By design, Claude limits it to material that helps in every channel and that no channel would object to the full workspace seeing. Memory notes of this workspace-wide kind are called workspace notes.